The standard plugin pattern, as presented in the plugin-structure skill of Anthropic's plugin-dev plugin, combines commands, agents, skills and hooks in one Claude Code plugin, with `code-quality` as its worked example. The skill recommends the pattern for four cases: production plugins for distribution, team collaboration tools, plugins requiring consistency enforcement, and complex workflows with multiple entry points.